**Reading the logs: two expensive endings in a Claude API migration agent**

An agent that ports database queries logs how each response ended. Two patterns in those logs waste tokens, and each has its own remedy.

*Pattern one: responses that stop mid-sentence.* These rows carry `stop_reason: "max_tokens"`. Someone had lowered the cap expecting tighter answers, but Claude is never shown `max_tokens`, so it writes as it otherwise would until the limit cuts it off. The parameter is a backstop. The harness made things worse by resending each truncated request unchanged. Such a response should be counted as a failed attempt, and the same cap should not be used for another try.

Average spend per attempt did drop under the low cap, which is why the problem went unnoticed. Anthropic observed the same effect in its coding runs: a tight cap cut off a large share of attempts, few of which were solved. Solves fell in proportion to the spending, leaving cost per solved task no better. For this agent a truncated port means discarded work, and that justifies a cap beyond the usual 64,000 for agentic work, as high as the model's maximum output. Responses of that size should be streamed.

*Pattern two: long apologies.* Some queries reference tables that were never supplied, and the response spends paragraphs explaining why the port is impossible. A stop sequence fixes this. A stop sequence is a string that ends generation when the model emits it. Register a sentinel and describe it in the prompt:

```text
If a referenced table definition is missing and you cannot proceed,
output <CANNOT_REVIEW>.
```

With `<CANNOT_REVIEW>` registered as a stop sequence, the response ends at that point and no output tokens go to the explanation.